**`ssh-keygen -l -f` for a refused Claude Desktop SSH login**

`ssh-keygen -l -f` prints the fingerprint of a key file. Run it in a terminal on your own computer when a remote machine still refuses your Claude Desktop SSH login after you corrected the connection's settings or signed in again:

```bash
ssh-keygen -l -f ~/.ssh/id_ed25519.pub
```

Replace `~/.ssh/id_ed25519.pub` with your own key file. Send the fingerprint of any key you sign in with to the machine's administrator, together with your username and the output of `ssh -v`.